# MCP Server Card working group

Server Card is an active Model Context Protocol (MCP) working group whose focus is discovery of MCP servers through a standardized Server Card document. It has two leads, David Soria Parra (GitHub `dsp-ant`) and Sam Morrow Drums (`SamMorrowDrums`). The Discord channel for the Server Card group is `#server-card-wg`.